A Ruby batch script writes descriptions for a furniture catalog with Claude, and its author plans to add a fixed five-second sleep after every 429 Too Many Requests response. He wonders whether five seconds is too long or too short.

He doesn't have to choose a number. The Anthropic Ruby SDK retries 429 responses from the Claude API by default, unless an `x-should-retry` response header says otherwise, and it times the pause between attempts itself. If the response has a `retry-after` header, the SDK waits as long as that header says. Otherwise it uses a short exponential backoff, a delay that grows with each attempt. The pause can therefore differ from one failure to the next. The same waiting rule applies to the other errors that the SDK retries, such as timeouts and 5xx server errors, with up to two retries by default.